`User-Agent` is a request header worth setting in any integration that calls the Claude Code Analytics API. Its value identifies the calling application, and sending it helps Anthropic understand usage patterns. The suggested form gives the app's name, its version and a URL in parentheses:

```text
User-Agent: YourApp/1.0.0 (https://example.com)
```